**If I hit my weekly cap in Claude, can I just switch to another model?**

Changing models doesn't get you a new weekly allowance, because Claude's weekly limits apply across all models. Weekly limits are one of the two types of usage limit on paid Claude plans, alongside the five-hour session limit. On top of the all-model limit, some plans have a separate weekly limit for Fable, so whether you have that extra limit depends on your plan. Your model choice still matters in another way: the Claude model you chat with is among the factors that affect how much usage you consume.